**`~/.claude/workflows/` in Claude Code**

`~/.claude/workflows/` holds workflow scripts, which are `.js` files that the runtime executes to spawn and coordinate many subagents. Claude Code loads them at startup when workflows are on, and every saved workflow runs as a `/<name>` command. Scripts in this directory are available across all your projects on the machine. A workflow with the same name in a project's `.claude/workflows/` takes precedence over the global one.